A data engineer scripting against a corporate PowerPoint file sees placeholder types shown as numbers and needs to know which one marks the main content box. The ppt-template-creator skill from Anthropic's anthropics/financial-services repository identifies python-pptx placeholder types this way: TITLE is 1, BODY is 2 and OBJECT is 7. Type 7 is the one it uses to locate the true start of the content area:

```python
for idx, layout in enumerate(prs.slide_layouts):
    for ph in layout.placeholders:
        try:
            if ph.placeholder_format.type == 7:  # OBJECT type
                top = ph.top / 914400
                print(f"Layout [{idx}] {layout.name}: OBJECT starts at y={top:.2f}\"")
        except:
            pass
```

The printed `y` value, in inches, is where content should begin. In the generated placeholder tables, TITLE (1) labels slide titles and BODY (2) labels subtitles, footers and source notes.